`sep-2640.yaml` is the SEP traceability file that accompanies the conformance tests for SEP-2640, the Model Context Protocol (MCP) Skills Extension created on 2026-04-23. The tests include scenarios for both clients and servers. They and the traceability file are found in pull request conformance#330 of the `modelcontextprotocol/conformance` repository. The extension under test defines how Agent Skills, which are directories of workflow instructions for an agent, are served through MCP resources.